**`/init` in Claude Code**

`/init` is a Claude Code command that scans the project and writes a file named `CLAUDE.md`. That file is a summary covering three subjects: the project's build commands, its architecture and its conventions.

```
> /init
```

The command needs no configuration. It suits the first time you work in a repository, when a structured overview of the project is what you need.